Hyun-woo is building a "Removed CAN-123" toast message and planned to read the ticket's key from the server's reply to the delete call. He checks whether that reply contains the ticket.

In Canopy it does not. The build plan for this JIRA-like app (`prompts/canopy/BUILD_PLAN.md`, in the archived repository anthropics/riv2025-long-horizon-coding-agent-demo) gives both delete routes in `shared/src/endpoints.ts` an inline Zod schema as their response, rather than the deleted entity:

```typescript
deleteProject: { method: 'DELETE', path: '/projects/:id', response: z.object({ success: z.boolean() }) },
deleteIssue: { method: 'DELETE', path: '/issues/:id', response: z.object({ success: z.boolean() }) },
```

The reply holds a single boolean field, `success`. By contrast, `getIssue` and `updateIssue` respond with `IssueSchema`. Hyun-woo has to keep the key from the issue he already loaded, since `deleteIssue` will not send it back.